**A first test message in a new channel**

The design studio's assistant went live in Slack an hour ago, and Tobias, the studio manager, wants one quick test in `#brand-refresh`, a channel he didn't pick during launch.

The test confirms that Claude Tag (Claude in a team's Slack channels, on Team and Enterprise plans) answers mentions there. Since the channel wasn't selected at launch, Tobias adds Claude first:

```text
/invite @Claude
```

Then he mentions Claude with a small request:

```text
@Claude summarize what this channel decided this week and list any open questions
```

He can call the check passed when Claude replies in a thread under his message and the reply ends with a footer that names the model and includes a **Configure** link. In a channel that was selected at launch, he would skip the invite and go straight to the mention.